Draft financial statements, namely the P&L, balance sheet and cash flow statement, are generated and reviewed by management along with key metrics one close day before the hard close in Anthropic's finance plugin. That day also includes posting provisions for income, sales and property tax, completing the equity roll-forward for stock compensation and treasury stock, and finalizing every journal entry, a step called the soft close. A detailed flux (variance) analysis and written variance explanations are prepared as well. The `close-management` skill in knowledge-work-plugins lists all of this as Close Day 4 (T+4).